**How to connect Claude Code to a remote MCP server**

MCP servers expose tools and resources that Claude Code can access. A remote one is maintained by its vendor, so the developer has no local server to manage. The steps below follow Anthropic's description from June 18, 2025, when it announced remote MCP support in Claude Code.

1. **Find a server.** Anthropic keeps an MCP directory that lists recommended servers, and it points new users to the documentation for getting started.

2. **Add the vendor's URL to Claude Code.** Anthropic says that no manual setup is required beyond adding the URL.

3. **Authenticate once.** Claude Code has native OAuth support for remote MCP servers, which Anthropic says ensures secure connections to your existing accounts. After you authenticate to a server a single time, Claude Code handles the rest. You have no API keys to manage and no credentials to store.

4. **Leave upkeep to the vendor.** The vendor takes care of updates, scaling and availability. This is the basis of Anthropic's claim that remote servers need less maintenance than local servers.

Two of these steps make up the connection itself: adding the URL and authenticating. The running of the server infrastructure stays with the vendor that provides it.